The MCP Discord server is one of the Model Context Protocol (MCP) project's primary communication channels, used for real-time or ad-hoc discussion. SEP-994, the community communication guidelines created on 2025-07-17, sets its audience: the server is designed for MCP contributors. It is not intended as a place for general MCP support.